`zoom-meeting-sdk-react-native` is a skill in the partner-built Zoom plugin for Claude, kept in Anthropic's GitHub repository anthropics/knowledge-work-plugins. Its instructions live in `partner-built/zoom-plugin/skills/meeting-sdk/react-native/SKILL.md`. The skill is meant for embedding Zoom meetings in React Native iOS/Android apps through the `@zoom/meetingsdk-react-native` package. Its coverage spans four areas: JWT auth, the flows for joining and starting meetings, platform setup, and troubleshooting the native bridge between the JavaScript wrapper and the iOS/Android SDKs.